**Small team here, and we'd like customers to pay for the Claude calls our product makes. Am I right that linked billing saves us from building invoicing?**

That's right. With linked billing on the Claude Platform, introduced in beta on November 17, 2026, your platform sends the requests and Anthropic bills the end customers directly. Anthropic hosts both the approval flow, where a customer agrees to link its Claude Platform organization to your platform, and the billing itself. You have no metering or invoicing to build for that Claude API usage. Anthropic says this lets platforms launch faster, since they can offer Claude to customers without first building the billing.